On a night shift, operations analyst Benedict notices that the gateway machine for Claude Code sessions contacts Anthropic roughly twice a minute, and he can't match the calls to any session's request.

He is seeing the heartbeat of the self-hosted Agent Proxy. The proxy calls the Anthropic API for itself to do four tasks:

* get short-lived tokens with its key
* redeem runners' and sessions' credentials for Anthropic tokens, which the API accepts directly
* send a heartbeat about every 30 seconds with details such as a random ID and its version
* fetch the certificate authority (CA) certificate for the GitHub relay

The running proxy sends no telemetry and calls no other Anthropic address for itself. Downloading the proxy's binary is separate: on a VM and in Kubernetes, the proxy's own Claude Code does that from the Anthropic API.